The limit reset in Claude's Holiday 2026 usage promotion is a single-use clearing of five-hour and weekly usage. Only plans that started, and seats that were added, before December 21, 2026 at 10am PT receive it. It must be used by December 24, 2026 at 11:59pm PT, and it expires if left unused. HIPAA-enabled organizations don't get it. A user who moves to a smaller plan can't use it, and one who moves to or from a Team plan, or buys a plan again after it ends, may lose it.